**My annual report PDF has paragraphs plus lots of chart images. Will Claude cite the charts too?**

Only the text is citable. When you enable citations on a PDF in the Claude API, the API extracts the file's text and divides it into sentences, and Claude cites from those sentences. Each citation locates its passage by page number, with the first page numbered 1. Claude can't cite images, so the chart pictures can't serve as cited sources, while the paragraphs can as long as their text is extractable. The same limit has a larger consequence for scans: a PDF that is a scan of a document and has no extractable text can't be cited at all. The PDF document type is intended for PDF files with text content.